**Q: I love the tracker Claude built for my Home Screen, but I'd rather glance at it without unlocking my phone. Can it go by the clock?**

It can, if it has a Lock Screen version. Touch and hold the Lock Screen, tap "Customize," and tap the area above or below the clock. Choose "Claude," then add "Widgets." Finally, tap the widget you just placed and pick which of your custom widgets it should show.

Some custom widgets don't have a Lock Screen version. If yours is one of them, ask Claude to add one. Custom widgets in Claude for iOS are in beta on the Pro, Max, and Ultra plans.